At soft freeze, 2.5 months before a Model Context Protocol (MCP) specification release, release managers publish the frozen scope and the list of deferred proposals. SEP-3398, accepted 2026-10-14, limits changes from then until hard freeze (1 month before release) to bug fixes, polish, and clarifications within that scope. Such corrections must be merged before hard freeze and follow normal review and applicable testing requirements. New features and substantial redesign move to a later cycle.